**Q: How do the leaders of claude-tag-plugins decide what happens to someone who breaks the code of conduct? Is there a scale?**

There is a four-level scale. The Code of Conduct for anthropics/claude-tag-plugins calls it the Community Impact Guidelines, and community leaders follow it when determining the consequences for any action they deem a violation. The levels, in order, are:

1. Correction
2. Warning
3. Temporary Ban
4. Permanent Ban

Each level pairs a "Community Impact", which describes the kind of behavior involved, with a "Consequence", which describes the response. Correction brings a private, written warning, while Permanent Ban removes a person from any public interaction within the community.